`~/.claude/child-logs/` became the destination for Remote Control's session debug logs in Claude Code 2.1.326, released November 16, 2026. The logs affected were the ones written under the `--verbose` flag. A user of that version who turned on `--verbose` for Remote Control would find the session debug logs in this folder:

```
~/.claude/child-logs/
```